**Questions and answers: what to expect from a tres-report-analyzer summary**

tres-report-analyzer is a skill in the TRES Finance plugin for Claude Code. It instructs Claude to analyze an XLSX report exported from TRES Finance and to write a findings summary.

**How long will the summary be?**
The skill sets a ceiling: the total response stays under 500 words unless the user asks for more detail. Concision is the stated aim, on the grounds that the user wants insights and does not want a data dump.

**How does it start?**
One line comes first, saying which report the file is and what period it covers.

**What happens when a report produces many findings?**
Claude is told to prioritize the top 5 and to mention "N more items" that the user can ask about.

**Will the figures be exact?**
They are to be actual numbers taken from the report data, and vague descriptions are ruled out. Large values are rounded sensibly, as in the skill's example, where $1,234,567.89 is written as $1.23M.

**Why might two hyphens appear in the text?**
A style rule bars em-dashes and en-dashes and tells Claude to use -- in their place.

**How does the summary end?**
The last element is a short note on possible follow-up questions. An offer to drill into a specific asset or wallet is the example that the skill gives.